**Troubleshooting: cache hits vanish after a user follow-up on Claude Haiku 4.5 with thinking**

*Symptom.* An agent on the Claude API uses thinking, tools and prompt caching with Claude Haiku 4.5. Cache hits look healthy during the tool loop. As soon as the user sends a new text message, the messages miss the cache, even though a cache breakpoint was set on the `tool_result`.

*Cause.* Claude Haiku 4.5 by default retains thinking blocks for the turn in progress only. A user message holding a `tool_result` is part of that turn and leaves its thinking alone, which explains the good behavior inside the loop. Any user message that isn't a tool result clears out all thinking blocks that came earlier, and the cache misses from the first one removed.

*Why the breakpoint didn't help.* A thinking block can't carry `cache_control`; it is cached as part of the content preceding a later breakpoint. The block Claude wrote before its `tool_use` is therefore inside the content that the `tool_result` breakpoint covered. Stripping takes that block too, which places the start of the miss earlier than the breakpoint.

*How to confirm.* Check that the model keeps only the turn in progress. Besides Claude Haiku 4.5, that group includes Claude Sonnet 4.5, Claude Opus 4.1, Claude Opus 4 and Claude Sonnet 4 on platforms still serving them. Then check that the miss coincides with a user message that isn't a tool result.

*Options.* Thinking block clearing can change a model's default in either direction. Alternatively, use a model that keeps thinking from all earlier turns, such as Claude Haiku 5.5 or Claude Sonnet 5.5. Kept blocks allow cache hits across a conversation, use more of the context window and are billed as input.